**How to run the pre-submission check in the grant-rfp-writer skill**

The grant-rfp-writer skill in Anthropic's Small Business plugin sets out seven checks to run before any grant or RFP response is sent. Two terms appear in them. The compliance matrix is a table, built before any writing, that maps each requirement in the solicitation (the funder's published request) to the part of the response that answers it, with a status on every row. A gap marker is a note left in the draft where a number, reference or credential is missing, naming who can supply it.

1. Confirm that every row of the compliance matrix is complete.
2. Confirm that every page limit and format limit is respected. Measure these; the skill does not accept an estimate.
3. Confirm that every form is present and signed.
4. Search the whole package for placeholders and gap markers. None may remain anywhere.
5. Confirm that the portal registration is active and that the credentials have been tested.
6. Confirm the deadline, using the time zone given in the solicitation.
7. Compare file names and file formats with what was specified, and make sure they match.

Leave enough time to finish this list ahead of the due date, because the skill also advises submitting early. It describes portal traffic on deadline day as "a real and recurring cause of missed submissions," and it warns that there is no appeal when a submission is missed that way.